**A false alarm when diffing Claude API requests**

Comparing two consecutive request bodies to debug prompt caching usually turns up one harmless difference: a block from the previous turn had a breakpoint in the first request and has lost it in the second. That block is still served from the cache, so the difference explains no miss. It appears in every adjacent pair because the breakpoint travels forward with the latest turn. The field responsible is `cache_control`, and removing it from both payloads first keeps the diff focused on real invalidators.

```json
"cache_control": {"type": "ephemeral"}
```